`files_from_dir()` in the Claude Python SDK, `Upload::from_dir()` in the Rust SDK and `ant apply` in the CLI are the three ways to upload a whole directory as a custom Agent Skill. The directory is the Skill bundle: a `SKILL.md` file plus supporting scripts or resources. In Python, the helper is imported from `anthropic.lib` and takes the directory path:

```python
from anthropic.lib import files_from_dir

files = files_from_dir("financial_skill")
```